**Q: Which computer use tool versions work with Claude Sonnet 5.5? We deploy to more than one cloud.**

It depends on the platform and the tool version:

- `computer_toolset_20260801`, the current computer toolset, is the only form Claude Sonnet 5.5 accepts on the Claude API and on Google Cloud.
- `computer_20251124`, an earlier tool, returns a 400 on the Claude API and Google Cloud. Amazon Bedrock still accepts it for this model.
- `computer_20250124` is not accepted for Claude Sonnet 5.5 on any platform.

An agent that uses `computer_20251124` can therefore keep running with Claude Sonnet 5.5 on Bedrock, while the same request fails on the Claude API or Google Cloud. Code on `computer_20250124` has to change wherever you deploy.